Someone using Claude on the web, in Claude Desktop, on iOS, on Android, or in Claude Code is on a surface where asking Claude to send files to a supported connected app, or save files from one, is generally available. Claude Code on the web is the stated exception. That list of platforms describes the availability of file transfers with connectors, as given in Claude's changelog.